**Why am I seeing Bash-related blocks in a Claude Messages API response when all I enabled was an Agent Skill and code execution? And which one has my file?**

Those blocks are expected. The code execution tool has a Bash sub-tool, and it uses that sub-tool to run the Skill's code. As a result, the files a Skill generates, such as a presentation from the `pptx` Skill, are reported in Bash result types.

Look in the response content for the `bash_code_execution_tool_result` block. Generated files are listed within it as `bash_code_execution_output` items, and each item's `file_id` is the value you pass to the Files API for download. These are the result types returned by current code execution tool versions, including `code_execution_20260521`.